`--output-format json` and `stream-json` output in Claude Code changed in version 2.1.311. Inside strings, DEL characters, C1 control characters and Unicode format characters are now written as `\uXXXX` escapes. The change affects how the output text is written, and the values obtained by parsing that output are unchanged.

```
--output-format json
```